An auto insurer's claims assistant gets two inputs for its next turn: a repair estimate that has finally finished, and the adjuster's typed note. The code appends them in arrival order, so the note sometimes comes first.

The assistant runs estimates as async tools on a Claude Messages API message thread (beta), and there the order is fixed. The estimate is a late result, a tool result delivered after the call has kept running. It belongs in the continue request's first message, ahead of any text in that message. In the Python SDK:

```python
reply = client.beta.messages.create(
    model="claude-opus-5-6", max_tokens=16000,  # same fixed fields as the create request
    messages=[{"role": "user", "content": [late_result, adjuster_text]}],  # blocks you built
    thread={"type": "continue", "previous_message_id": previous_id},
    betas=["message-threads-2026-08-12"],
)
```

Correct placement doesn't guarantee acceptance. The request can still return a 404 `thread_not_found`, in which case the full conversation, result included, goes into a new create request.